**Limits of `session.status_idled` as a trigger**

`session.status_idled` is the webhook counterpart of the `session.status_idle` stream event in Claude Managed Agents. It cannot be the only trigger for serving a session with async tools, in which the agent goes on working while calls are open. Such a session remains `running` while anything else can continue, so the webhook might never fire for a call that waits on the client. A webhook-based client needs one more source of events: an open stream, or a listing of the events of `running` sessions.